When a Messages API request to Claude Fable 5.2 specifies no effort level, the value in force is `high`, the model's default there. Defaults are not the same across Claude models: Claude Opus 5.5, for example, defaults to `medium`. A developer comparing cost between those two without setting effort is therefore comparing Claude Fable 5.2 at `high` against a model at a lower level.